# Sprint planning notes: four Claude Platform tickets

**Ticket 1: stop parsing error bodies.** Our client reads the response body to tell one failure from another. SDK error codes, added on November 4, 2026, made that unnecessary. Every API error carried the API's error code, message, and details, and every code had its own exception class. Our Go service needs a different approach, because in Go each code was a constant. *Dependency:* update to the latest version of the SDK first.

**Ticket 2: trial message threads.** This Messages API beta from November 2, 2026 kept a conversation on the server so that follow-up requests carried only new messages. We asked which deployments can join the trial. The launch named the Claude API, Claude Platform on AWS, Claude Models on Google Cloud (Anthropic managed), and Claude in Microsoft Foundry. Our Foundry deployment qualifies. Our Amazon Bedrock deployment was not on that list and stays out of scope.

**Ticket 3: Dreams experiment.** The experiment was waiting for Claude Fable 5.2 to become a supported model, which happened on November 9, 2026. Dreams was still a research preview on that date, so the ticket is labeled exploratory.

**Ticket 4: "sign out everywhere" button in the IT tool.** The Admin API added this on November 5, 2026, in beta, for Claude Enterprise (claude.ai) organizations, and the call needs a beta header. The button text must not say "remove user". The member remained in the organization and was able to sign in again, and some things were not ended by the request. *Action:* document those exceptions in the help text before release.